**Can Claude Sonnet 5.6 send an image back?**

*Building a little design-feedback tool, fun side project! Users upload a mockup and I'd love for Claude Sonnet 5.6 to return an edited picture. Doable?*

Only the upload half works as you describe it. Claude Sonnet 5.6 accepts text and images as input, and its output is text. It can look at the mockup together with your written instructions, and visual understanding is one of its typical uses, but the reply arrives as text rather than as a new image. Design the tool around written feedback, such as a list of layout problems and suggested changes. Returning an edited picture would require a separate component outside the model.